**Preserved thinking: code paths that can break it**

Preserved thinking, on Claude models such as Claude Fable 5.2 and Claude Sonnet 5.5, keeps a `thinking` block valid only while the `system` prompt, `tools` and earlier `messages` match what produced it. These code paths can change those parts between requests:

- the request builder
- compaction or truncation
- reminder or context injection
- media handling
- persistence and resume, meaning anything that re-reads the conversation from a store and re-renders it
- process restart and deploy
- plugin or MCP connection
- sub-agent transcripts
- model switching